# Lab exercise: let a nightly job list workspaces through the Claude Admin API

**Task.** A nightly CI job must list the organization's workspaces with the `ant` CLI, with no interactive login. Use workload identity federation, in which the job exchanges an identity token (a JWT) for an access token according to a federation rule.

**Part 1. What must exist first?**

*Solution.* A service account whose `organization_role` is `admin`, and a federation rule that targets it with `oauth_scope: org:admin`. Both settings are needed. A human has to create this one rule in the Claude Console, so schedule that step with a person.

**Part 2. Configure the job for one command.**

*Solution.*

```bash
export ANTHROPIC_FEDERATION_RULE_ID=fdrl_...
export ANTHROPIC_ORGANIZATION_ID=<org-uuid>
export ANTHROPIC_SERVICE_ACCOUNT_ID=svac_...       # may be omitted
export ANTHROPIC_IDENTITY_TOKEN_FILE=/path/to/jwt
ant beta:organization:workspaces list
```

`ANTHROPIC_IDENTITY_TOKEN` can supply the JWT in place of the file. No exchange code is written: the CLI obtains the access token and refreshes it ahead of expiry. An SDK client behaves the same way when it is constructed with no arguments.

**Part 3. The job grows to list members and invites as well. What changes?**

```bash
ant beta:organization:workspaces list
ant beta:organization:users list
ant beta:organization:invites list
```

*Solution.* Each `ant` command is a new process. With the environment variables, each process needs its own unused JWT whenever the token has a `jti` claim, since such a JWT is accepted once by default. Switch to a federation profile instead. The profile saves the access token from one command to the next, so the three commands do not each need a new JWT.